**Q: What makes replies appear token by token in the Chat SDK × Claude Managed Agents quickstart?**

A single query param, set when `src/managed-agents.ts` opens the Managed Agents event stream:

```ts
event_deltas: ["agent.message"]
```

It is always on in this quickstart. With it, each agent message arrives as three things: `event_start`, which gives the id the buffered message will carry; a run of `event_delta` text fragments while the model writes; and finally the buffered `agent.message` itself.

The bridge code maps these onto the Chat SDK. On `event_start` it opens a streamed `thread.post(asyncIterable)` so the bubble appears immediately. Each fragment is pushed straight through, and the buffered event closes the post.